**Surely workflows are opt-in? I assumed changing my Claude Managed Agents agent to `multiagent_20261001` adds nothing unless I ask for it.**

It's the reverse. When the update that moves an agent off `coordinator` omits `workflows` and `subagents.inline_agents`, both take their default, which is enabled. The agent can then start workflow runs (programs that run many agents in the background) and define subagents itself.

To keep either one off, set it to `{"type": "disabled"}` in that same update. This block turns off workflows and leaves inline agents enabled:

```json
{
  "multiagent": {
    "type": "multiagent_20261001",
    "subagents": {
      "type": "enabled",
      "predefined_agents": [
        { "type": "agent", "id": "agent_01J8XkN5uT3vHpLqRfWdY2" }
      ]
    },
    "workflows": { "type": "disabled" }
  }
}
```

Disabling `subagents.inline_agents` with no listed agents returns a 400 error. Multiagent orchestration is in beta, and Amazon Bedrock accepts only `coordinator`.